Three next-step suggestions at most, none of them already turned down in the same session: that limit governs how a daily call list wraps up in Anthropic's Small Business plugin. After a one-line recap, the lead suggestion is typically "write this outreach," which invokes `outreach-composer` for leads better reached by email than by phone. Optional additions are "update the CRM" for `crm-autopilot` and "fill my funnel" for `/grow-pipeline`. This closing offer belongs to the `call-list` skill.